**When one JWT is not enough**

Planning how many tokens your identity provider must issue for a Linked billing integration (Claude Platform, beta)? The count can be two JWTs, and the cause is a mismatch of audiences. Your OAuth app expects one audience for client authentication, while the federation rule that lets your back end act as the operator service account has its own. If you created the rule with its audience empty, that audience is usually not the same as the app's **Expected audience**.